**Wrong `MessageCreateParams` after switching to the beta client in Java**

*I changed my call from `client.messages()` to `client.beta().messages()` and left everything else alone. There's only one `MessageCreateParams` in the Anthropic Java SDK, so my imports should still be fine, right?*

No, two classes share that name. Both `com.anthropic.models.messages` and `com.anthropic.models.beta.messages` define a `MessageCreateParams`, and your import has to match the client path that you call.

For `client.messages()`:

```java
import com.anthropic.models.messages.MessageCreateParams;
```

For `client.beta().messages()`:

```java
import com.anthropic.models.beta.messages.MessageCreateParams;
```

Since you moved to the beta path of the Claude API, replace the first import with the second. The simple class name reads identically in your code either way, so the import line is the place to confirm which one you are using.